Grounded answers need not be word-for-word copies of the reference material. In Anthropic's IT support example, the clipped step "Install GlobalProtect from software center" came back from Claude as "First, install the GlobalProtect VPN client. You can find this in our software center." Each entry was turned into a warmer, more detailed numbered list, and the VPN procedure grew from three steps to four. Details such as password.ourcompany.com, GlobalProtect and "vpn.ourcompany.com" were preserved. The example illustrates using retrieval for contextual consistency, which grounds responses in a fixed information set.